The Outtake team's answer to where an agent should be constrained is the orchestration layer, the level that holds rules such as "always do X, Y, Z when investigating a domain." Outtake recommends hardcoding guardrails there while keeping those constraints from reaching into low-level judgment calls. In the team's view, "The improvisation space is where the best results come from." The recommendation is among the best practices Outtake took from building the Recon Agent, its long-running cyber investigator on Claude.